Reading a stored `type_uid` backward tells you what happened to a security control attestation in an Open Cybersecurity Schema Framework (OCSF) 1.6.0 event. `300401` (Create, `activity_id` `1`) means `attested`. `300403` (Update, `3`) means either `changed` or `renewed`. `300404` (Delete, `4`) means `cleared`, and `300411` (Deactivate, `11`) means `lapsed`. `300499` (Other, `99`) covers every value outside those five, and `activity_name` then holds the value itself. These words come from the `action` field of the Anthropic Compliance API's `org_security_control_attestation_updated` activity.